**Prompt cache lifetime**

The prompt cache lives for 5 minutes, according to the Claude Academy course "Claude with Amazon Bedrock". The cache is where prompt caching keeps the work that Claude did on an input so that later requests can reuse it. Because of this lifespan, prompt caching is most beneficial for conversations or workflows that make multiple requests with overlapping content within a short timeframe.